**Support ticket: Azure link to Anthropic picked up on a second computer**

*Reported:* I began linking our Azure subscription to our Anthropic organization in the Verification Portal on my desktop. On my laptop the attempt is missing. Our cloud team also wants to know who runs what and what access results.

*Reply, missing attempt:* The portal begins saving a linking attempt once you click **I've granted access**, which you do after the cloud setup finishes. Even then, the saved attempt exists only in the browser where you clicked. Go back to the desktop browser to continue.

*Reply, what to enter:* Azure needs a pair of identifiers, the subscription ID and the directory (tenant) ID. Confirm as well that a Claude model is already deployed in Microsoft Foundry in that subscription, since this is a prerequisite for linking.

*Reply, who runs what:* The portal displays two commands, and they call for different permissions.

1. The first goes to a person with a Microsoft Entra role such as Cloud Application Administrator.
2. The second goes to an owner of the subscription.

Since you are not the cloud admin, forward both commands and include the directory (tenant) ID in your message.

*Reply, resulting access:* Anthropic receives the Reader role on the subscription. Tell the cloud team plainly what that covers: Reader can view the subscription's resources and settings, and it can also view some data, logs being one example.

*Next action:* Wait for both commands to complete, click **I've granted access**, and carry on in that same browser.